Running a newsletter for a local hiking club, a volunteer follows the members' Telegram and Discord groups and often looks up public data, such as Deutsche Bahn train information. She asks whether Claude can reach both kinds of service.

AnythingMCP, found in the Claude marketplace, supplies ready-made connectors that turn a service's API into tools Claude can use. Its messaging and social connectors include Telegram, WhatsApp Business, Discord, Reddit, Pinterest and LINE. Its open-data connectors include Deutsche Bahn, Destatis, Handelsregister, OpenPLZ, Companies House, Nominatim and NINA. The volunteer would add Telegram and Discord from the first group and Deutsche Bahn from the second. According to the listing, each ready-made connector takes one click to add, and she writes no connector of her own.